`AnthropicGoogleCloud` is the Python SDK client, in beta, for Claude Models on Google Cloud (Anthropic managed), the Anthropic-operated Claude API reached through a Google Cloud project. It is installed with the `google_cloud` extra of the `anthropic` package and imported from `anthropic` itself.

```bash
pip install -U "anthropic[google_cloud]"
```

```python
from anthropic import AnthropicGoogleCloud

client = AnthropicGoogleCloud()
```